Tying a streamed message to the particular subagent that produced it is possible in the TypeScript version of the Claude Agent SDK. Assistant and user messages from a subagent hold an identifier equal to the `task_id` of that subagent's task events, so messages and events can be matched. The identifier remains the same after the subagent is resumed. It is named `agent_id` and requires TypeScript Agent SDK v0.3.292 or later.